**What actually determines how I carve up my prompts before hill-climbing? Is there a standard ratio?**

The number of cases you have determines it. When you hill-climb a Claude-powered app with `/claude-api hillclimb`, choose the lightest structure that still yields a held-out number you can trust, meaning a score from cases the transcript-reading analyzer never saw. The default is train/test, drawn at random and stratified by `tags[0]`, never by baseline score. A small set, or a cross-case metric such as ranking, isn't split at all: score everything each round, use repetitions to reduce noise, and label the scores directional. At roughly 150 cases or more you can optionally add a validation slice, though for most evals that extra bookkeeping isn't worth it.